**When a plugin eval report gets published**

Users signed in to Claude Code with a claude.ai subscription, and whose accounts have artifacts available, get an extra copy of their `claude plugin eval` HTML report as a private artifact; the output announces it with `Published: <url>`. The absence of that line, for instance under API-key authentication, means the file on disk is the report. To stop the publishing and keep the report on your machine, add the flag `--no-publish`:

```bash
claude plugin eval . --threshold 0.8 --no-publish
```